Existing program enrollments can conflict with the beta Enterprise Frontier Safeguards (EFS), so give Anthropic support or your Anthropic account team a list of the access programs your organizations take part in. Some of those programs and EFS can't be held together on Claude Models on Google Cloud (Anthropic managed). One combination that is allowed is EFS with the Cyber Verification Program.